A traveler approves the Claude login on a trip-planning site, but the final step, trading the authorization code for tokens, returns `unauthorized_client`. Moments earlier, an administrator had changed the app's permissions.

With signing in with Claude (a Beta Service), `unauthorized_client` on a code exchange can mean that **Offline access** was turned off after the person approved a request with the `offline_access` scope. The remedy is to turn **Offline access** back on from the app's **Permissions** tab. This refusal doesn't use up the code, so the site can send the same code again, provided that it does so before the code expires.

If the setting wasn't the reason, the site's developers should contact their Anthropic account team, which is the step for any other cause of `unauthorized_client` on a code exchange.